# Questions About the Phone Number on a Claude Account

These answers concern Claude's two-step verification by text message, which asks for a six-digit texted code after an email, Google, or Apple sign-in.

**I verified my phone when I created my account. Is that two-step verification?**
No. The phone verification completed at account creation is separate from two-step verification by text message.

**Two-step verification is on, but I never enabled it. What does that mean?**
Someone else may have access to your account, and the same is true if you don't recognize the number. Open any Help Center page, click the message icon at the bottom right, and report it to Support. Even then, Support can't sign you in without a code.

**How do I send codes to a different number?**
Do it while your current number still gets texts. In a web browser, go to claude.ai, then Settings > Account. Click "Change" beside Text message codes in the Two-step verification section, type the new number, and click "Text me a code." Enter the six-digit code that arrives at the new number and click "Confirm." Codes go to that number from then on.

**How do I stop the codes altogether?**
Open Settings > Account at claude.ai in a web browser. In the Two-step verification section, click "Turn off" beside Turn off two-step verification, and confirm with "Turn off" in the dialog that appears.

**Will turning it off log me out?**
It won't. Claude displays "Two-step verification is off," and you stay signed in.

**Can I make these changes at any time?**
Changing the number and turning the feature off both work only shortly after you sign in. Signing in again requires a texted code, so don't log out if your number can't receive texts.